**I found the setup gap that made my Claude Code project threads guess and stall. Should I explain it to each thread and resend the whole batch?**

Fix it once at the project level instead. In Claude Code Projects (public beta), the fix goes in one of two places: the project instructions, which every new thread starts with, or the cloud environment that cloud threads run in. Once the gap is closed, hold off on resending everything. Send a single thread first, and only after that send the rest of the work again as new threads.